**I used Remove this scope on a channel in Claude Tag, thinking that kicks Claude out. Someone tagged it and it replied. Why?**

**Remove this scope** deletes the channel's Claude-side data, but Claude stays in the Slack channel. It keeps responding where the channel's workspace has its own setting on, or where the workspace has no setting of its own and the setting on the **Slack** page is on. When someone tags Claude again, it starts fresh, using the access that it inherits from the workspace.

To stop Claude as well as delete the data, run this in the channel first, and then have an Owner remove the scope:

```
/remove @Claude
```